**We run several workspaces under one Anthropic organization. I figured a deployment could use a memory store from any of them, since the org is the same. True?**

That is mistaken: sharing an organization is not enough. In the `anthropic_beta_deployment` data source of the Anthropic Terraform provider, `resources.memory_store.memory_store_id` is the ID of the memory store, and that store must belong to the caller's organization and workspace. Both conditions apply, so a store that belongs to a different workspace does not qualify even within the same organization. The ID itself takes the form `memstore_...`, and the data source exposes it as a read-only string on each `resources.memory_store` entry.